A Claude connector, which is a Model Context Protocol (MCP) server that someone has added to Claude, stays under the control of each person who uses it. Three controls apply:

- The person authenticates each connector individually.
- The person's permissions mirror their access on the external service.
- The person can disconnect at any time.

These controls form the user-control half of the security model, next to the hints that each tool declares.